Connected-app recommendations in Claude are unpaid. Claude accepts no payment to recommend any app that a person has linked to it, and the suggestions involve no sponsored rankings, no paid placements, and no advertising. The reason an app like AllTrails or Spotify appears in a conversation is that it matches what the person is asking for.